**Q: Could resuming push me into long context pricing even though I never add user content?**

Yes, on some models. In a Resumable Messages turn (the feature is in beta), the prompt grows without any new content from you, because the earlier output that the model sees on a resuming request is billed as input. Each continuation can therefore carry a larger prompt than the request before it, and that earlier output can trigger long context pricing.

This doesn't apply to every model, so check long context pricing for the model that you use. If your code resumes every pause, add up `usage` across the turn's requests and stop at a limit of your own choosing.